**Financial Data Analyst quickstart: commands and code style**

The Financial Data Analyst in anthropics/claude-quickstarts analyzes financial data via chat with interactive data visualization. The repository's CLAUDE.md lists four commands for it:

```bash
npm install      # install dependencies
npm run dev      # run dev server
npm run lint     # lint
npm run build    # build
```

Its code style is strict-mode TypeScript with proper type definitions, function components with type annotations, Recharts for data visualization, and React hooks for state management.